**Confirming a new CMEK key on Claude Enterprise**

Allow as long as 30 seconds for Claude Enterprise to check a customer-managed encryption key (CMEK) that you have just submitted. Seeing **The encryption key couldn't be added.** means finding the cause and retrying. With **Encryption key configured.** on screen, click **Done**; the key's protection applies to data written afterward. You start this process in claude.ai by opening **Organization settings**, going to Data and privacy, and finding **Encryption keys**.